Appending a new entry per round is the wrong way to maintain the written summary of an eval hill-climbing run on a Claude app. The `/claude-api hillclimb` workflow calls for a fresh snapshot, so after scoring, the old text is replaced entirely, with the up-to-date status table placed above the explanatory paragraph. The file that gets this full replacement every round is `narrative.md`.